Sending a cloud thread another message is what makes it pick up MCP tools you just set up. If you connected a new MCP server to your claude.ai account, or reconnected an existing one, while a cloud thread in your Claude project was already open, message the thread and the server becomes available to it afterward. Account-level MCP servers of this kind are called connectors. The Projects feature is a public beta for Pro, Max, Ultra, Team, and Enterprise.